**Q: In the Anthropic Terraform provider's `anthropic_beta_skill` data source, `skill_id` and `id` mean the same thing, right?**

That's right. Both are strings holding the unique identifier for the skill. They differ in how you use them: `skill_id` is an optional argument that you can set in the data block, while `id` is a read-only attribute that you read back from the data source.

```hcl
data "anthropic_beta_skill" "example" {
  skill_id = var.skill_id
}

output "skill" {
  value = data.anthropic_beta_skill.example.id
}
```

One caution applies to both fields. The format and length of these IDs may change over time, so a configuration that validates a skill ID against a fixed pattern or a fixed length could stop matching.